**Moving file references from Messages requests to Managed Agents**

Code that points to uploaded files by `file_id` doesn't transfer block for block between the two Claude APIs. `image` and `document` blocks accept a `file_id` in both places: in Messages requests and in a Managed Agents `user.message` event. The third block type that Messages requests accept isn't among those for the event, and it is `container_upload`. Model choice isn't a constraint here, since the Files API is available on all models.